**Q: What extra checking does a proof face when the math-olympiad skill is configured for Opus?**

Opus gets two layers of verifiers. The Opus defaults in `model_tier_defaults.md`, part of the math-olympiad plugin in anthropics/claude-plugins-official, begin with 5 general verifiers and thresholds of 4 confirms or 2 refutes, the same numbers as the Sonnet tier. On top of those, the skill adds one dedicated verifier for each pattern in `verifier_patterns.md`, its file of verifier patterns. That comes to 12 targeted attacks on the proof.

The dedicated verifiers affect the vote. Any pattern-specific "HOLE FOUND" result counts toward refute, so a flaw discovered by one of the 12 targeted verifiers adds to the refute tally.